**Nobody on my team can click "approve" hundreds of times during a multi-hour run. What's the intended setup?**

The `auto` permission policy in Claude Managed Agents (beta) exists for this case. A person can't approve every call in a long run, so the server checks each one and either allows it, denies it, or pauses for approval. Combine it with four other controls: limited networking, a key with narrow permissions, a budget, and an alert on idle sessions. The alert is useful because a paused session waits indefinitely. `auto` is not a human checkpoint, though. For any tool whose calls a person must review before they run, set `always_ask` on that tool and leave `auto` on the others.